**Since `"xlsx"` works as a `skill_id` in Claude Managed Agents, can I put `"invoice-rules"`, the name of our in-house skill, in that field too?**

No, names are how you reference Anthropic's pre-built skills. A custom skill, meaning one that your organization created through the Skills API, is referenced by the ID that the Skills API holds for it, which looks like `"skill_abc123"`. The `type` changes as well, to `"custom"`. Put an entry like this in the agent's `skills` array at creation:

```json
{"type": "custom", "skill_id": "skill_abc123", "version": "latest"}
```

`GET /v1/skills` lists skills. The Skills API is out of beta and needs no beta header, whereas agent creation uses `managed-agents-2026-04-01`. You can omit `version`, which then defaults to `"latest"`, or give a specific version number.